**Q: I left the version off an agent in my workflow's predefined list in `anthropic_beta_agent`. I assume Terraform will always use that agent's newest version, right?**

No. In the Anthropic Terraform provider, an `agent` entry under `multiagent.multiagent_20261001.workflows.enabled.predefined_agents` with no `version` stays at the version that was latest when you added the agent. Deleting a `version` that you had set keeps the current version too. An omitted version moves to the latest when `id` changes or when the entry's position in the list changes, so reordering the list can shift versions. To follow new versions, set `version` to the referenced agent's own `version` attribute:

```terraform
predefined_agents = [{
  agent = {
    id      = anthropic_beta_agent.example_beta_agent.id
    version = anthropic_beta_agent.example_beta_agent.version
  }
}]
```